**Q: Claude account vs. Vertex AI sign-in for Claude for M365: what gets stored?**

The credential that Claude for M365 keeps in local storage on the user's device depends on how the user signs in.

With a Claude account sign-in, the add-in stores an access token and a refresh token. It uses the refresh token to get a new access token.

With a Vertex AI sign-in, it stores a Google refresh token that has the `cloud-platform` scope. It also stores the OAuth client ID and client secret that the administrator configured for the deployment, so those values are present on the device of each user who signs in this way. The add-in does not encrypt these credentials.